**Q: A colleague told me that when my Claude Code plugin's MCP server is written in Python, I should set some unbuffered environment variable. Is that real advice?**

Yes. The plugin-dev mcp-integration reference lists setting `PYTHONUNBUFFERED` for Python servers among its best practices for stdio servers. A stdio server is a Model Context Protocol (MCP) server that Claude Code runs as a local child process and communicates with over stdin and stdout. The reference's Python example launches a module with `python -m` and puts the variable in `env` with the value `"1"`:

```json
{
  "python-server": {
    "command": "python",
    "args": ["-m", "my_mcp_server"],
    "env": {
      "PYTHONUNBUFFERED": "1"
    }
  }
}
```

Replace `my_mcp_server` with your own server's module name.